**Onboarding note to a new iOS engineer**

Welcome aboard. You will meet Claude in our codebase through Claude for Foundation Models, a Swift package that Apple's Foundation Models framework uses as a server-side model provider. Here is what to know before your first ticket.

Your machine needs Xcode 27, and the code runs on iOS 27, macOS 27, visionOS 27 or watchOS 27, the releases in which the framework supports server-side language models. Xcode 27, those operating systems and the package are all in beta, and the package's APIs might change while the beta continues.

The smallest useful program looks like this:

```swift
import FoundationModels
import ClaudeForFoundationModels

let model = ClaudeLanguageModel(
  name: .sonnet5,
  auth: .apiKey(ProcessInfo.processInfo.environment["ANTHROPIC_API_KEY"] ?? "")
)

let session = LanguageModelSession(model: model)
let response = try await session.respond(to: "Plan a 4-day trip to Buenos Aires.")
print(response.content)
```

Everything begins at `ClaudeLanguageModel`. You give it a `ClaudeModel` under `name:` (`.sonnet5` above, and `.opus5_5` is another) and a credential under `auth:`, here a development key read from the environment. The same initializer can take a `timeout`, a `serverTools` argument and a `baseURL`, which points at `https://api.anthropic.com` unless you override it. From there, `LanguageModelSession` sends the prompt, and the reply's text is in `response.content`.

Remember where that call goes. Our app talks to the Claude API directly, and Apple is not an intermediary, so it sees no prompts and no responses. Each run is usage on our Anthropic account, charged at standard API pricing, and for that our organization must keep either an available credit balance or an active billing method.